An admin who wants to stop users of the Claude Office add-in from creating, editing or uploading skills, without stopping admin-provisioned skills from running, denies `skills.authoring` in `access_policies`. Turning off built-in web search, web fetch and the web-search toggle while keeping code execution calls for `web_search`. Removing thumbs up/down feedback and its follow-up prompt calls for `thumbs`. Attachments to the conversation are controlled by `file.upload`, and keeping the add-in from running on the open document at all is the job of the kill switch, `addin.access`.

```json
{ "effect": "deny", "action": "skills.authoring" }
```